Usage and Cost are two tabs that Anthropic added to the Developer Console on June 27, 2024. They showed Claude API usage and billing with three breakdowns: dollar amount, token count, and API keys. A later update, on December 4, 2024, added the ability to group by API key on the Usage and Cost pages.